Two conditions apply to the AWS credentials that the Anthropic Terraform provider signs requests with on Claude Platform on AWS. First, they need the required IAM policy permissions. Second, they must come from the one account the provider block names, or the provider stops. With `aws_account_id = "123456789012"`, for example, credentials from a different account halt the run. The provider takes the credentials from the default AWS credential provider chain, and to use a specific profile you put its name in `aws_profile` in the block that sets `platform = "aws"`.